Twelve student teams at a university hackathon will build campus apps on Claude, each in whatever language it likes, and one team only wants to script from the terminal. The organizer has a Google Cloud project and wonders who will be left writing raw HTTP calls.

With Claude Models on Google Cloud (Anthropic managed), the Anthropic-operated API reached through a Google Cloud project, SDK clients exist for eight languages: Python, TypeScript, Go, C#, Java, PHP, Ruby and Rust. All of these clients are in beta, and teams should install the latest release. The terminal team can use the `ant` CLI, which has no client to construct.

Before the event, the organizer has to finish first-time setup, which has three parts: a Google Cloud Marketplace subscription, two services to enable, and an Anthropic organization. Having the Google Cloud project alone does not complete it.